**Q: I went through the whole month's bank feed in Xero and found no matching pairs. So I can be sure that no bill was entered twice?**

No. The gotchas reference of the month-end-prep skill, in Anthropic's small-business plugin, warns about exactly this. A bill entered twice in Xero sits as two unpaid documents and produces no bank line until one of them is paid. A scan of bank lines therefore reports the ledger clean while the duplicate waits to be paid twice. The reference's Bad example reads: "Scanned 212 bank transactions for the month. No duplicate pairs found." In that case the duplicate is in the bills list, not the bank feed.